`dart-fix-runtime-errors` is a skill in the Dart and Flutter plugin for Claude. It uses `get_runtime_errors` and `lsp` to fetch an active stack trace, locate the failing line and apply a fix. The final step is verification: the skill checks via `hot_reload` that the runtime error has been resolved.